A write-up of Claude API cost work opens with its assumptions: scope, quality bar, baseline, platform, and the pages fetched with their dates. Next comes the token profile, then the ranked shortlist of cost-cutting levers, then the proposed changes. After those it explains which levers were skipped and why. It closes on what happens next, which is a measurement budget ask, an eval prerequisite, or "no changes recommended". That six-part sequence is the report skeleton used by `/claude-api cost-optimize`.